Periodic runs that fix flaky tests need no one to start them, because they trigger automatically. Fixing a failed build is an example of a task that a user initiates. One-off requests take a third path and arrive as ad-hoc prompts in a chat interface. All three routes lead to Chunk, the Claude-powered maintenance agent from CircleCI.